Leaving a background session that you have attached to in Claude Code does not stop its work: you detach, and the session continues to run. The command that does this is the same one that closes the CLI in an ordinary session. It answers to two names, `/quit` as the alias and `/exit` as the main name.